**Retiring the script that pastes in fresh tokens**

A veterinary clinic chain runs an appointment triage agent on a self-hosted Claude Managed Agents server, which Anthropic account teams grant access to on request. Its model calls pass through a model gateway, a proxy that the chain operates, and the gateway accepts only tokens that expire quickly. A developer has been writing new tokens into the server's environment on a schedule.

The server can obtain such tokens itself. Set `inference.credentials.supplier` to `oauth_exchange` in the server's settings file and restart the servers. Each token then comes from two steps. First, the server calls an HTTP callback that you build, and the callback returns an assertion, a signed statement that is usually a JSON Web Token (JWT). Second, the server exchanges that assertion at your OAuth token endpoint for an access token. The access token is the credential that the gateway receives.